`model` is an argument of `client.organization.rate_limits.list()` in the Anthropic Python SDK and a query parameter on the Claude Rate Limits API organization endpoint. It takes any model ID or alias and filters the response to the one entry that contains that model. The workspace endpoint doesn't accept it.

```python
import anthropic

client = anthropic.Anthropic()

rate_limits = client.organization.rate_limits.list(model="claude-opus-5-6")

for entry in rate_limits:
    for limit in entry.limits:
        print(f"{limit.type}: {limit.value}")
```

The client needs Admin API credentials, which it reads by default from `ANTHROPIC_API_KEY`.